**Questions and answers: streaming or polling Claude Managed Agents events over HTTP**

*What are the ways to read a session's events without an SDK?*
There are two. A client can stream the events as server-sent events (SSE), or it can poll for them with ordinary GET requests. Both use the headers `Content-Type: application/json`, `x-api-key`, `anthropic-version: 2026-10-21` and the beta header `anthropic-beta: managed-agents-2026-04-01`, collected below in a shell array named `HEADERS`.

```bash
# Stream
curl -N https://api.anthropic.com/v1/sessions/$SESSION_ID/events/stream \
  "${HEADERS[@]}"

# Poll
curl https://api.anthropic.com/v1/sessions/$SESSION_ID/events \
  "${HEADERS[@]}"
```

*Does one poll always cover everything?*
Polled results are paginated. A further page is requested with the `page` query parameter:

```bash
curl "https://api.anthropic.com/v1/sessions/$SESSION_ID/events?page=page_abc123" \
  "${HEADERS[@]}"
```

*The polling URL looks like the URL for sending messages. Is that right?*
Yes, and the HTTP method separates the two jobs. `GET /v1/sessions/$SESSION_ID/events` reads events. `POST` to that path sends them, in a body with an `events` array. Several client event types use the POST form, among them `user.message`, `user.custom_tool_result` and `user.tool_confirmation`.

*Can the client stop reading once it sees `session.status_idle`?*
It has to check the reason first. The idle event carries a `stop_reason` object, for instance `{"type":"end_turn"}`. A session that reports `requires_action` has an unfinished agent and is waiting on the client. The client must either confirm a paused tool call or provide the result of a custom tool, meaning a tool that the client runs itself. Both replies are posted to the `/events` path.